Meko is a plugin listed in the Claude marketplace, at claude.com/marketplace/plugins/meko. Its tagline reads "Shared context for agents that work and learn together." The listing calls Meko a data-persistence cloud platform and says it is built for hybrid teams, a term it uses for teams made up of both AI agents and humans. The context Meko keeps for such teams covers agent memory, conversations and knowledge base documents.